**Q: I'm new to this. Does the Adspirer plugin only see my ad accounts, or can it look at my website analytics too?**

Its reach goes beyond ad accounts. According to its Claude marketplace listing, the Adspirer Advertising Agent plugin can also read Google Analytics 4 and Search Console. Google Analytics 4 is Google's tool for measuring site and app traffic, and Search Console reports on how a site appears in Google search. Note the verb the listing uses for these two: the plugin can "read" them. That differs from the wording for ad platforms such as Google Ads, Meta Ads and Amazon Ads, which the listing says you can run from Claude.